The Batch API, which processes large volumes of Claude requests asynchronously at a 50 percent discount on input and output tokens, lists two price sets for Claude Haiku 5.5, split by prompt length. MTok means one million tokens, and prices are in USD.

| Prompt length | Batch input | Batch output |
| --- | --- | --- |
| Up to 100,000 tokens | $0.05 / MTok | $0.25 / MTok |
| Over 100,000 tokens | $0.25 / MTok | $1.25 / MTok |

Prompt length includes all input tokens, cache reads and cache writes among them.